**Creating and listing a plugin's versions in Go**

An organization plugin keeps its versions under /v1/organizations/plugins/{plugin_id}/versions. Posting to that path adds a version and gives back one `*anthropic.BetaPluginVersion`, whereas a GET gives back a page of them as `*pagination.PageCursor[anthropic.BetaPluginVersion]`. Go developers reach these two operations through the `Versions` sub-resource of Anthropic's Go SDK, in beta: adding is `client.Beta.Organization.Plugins.Versions.New` and enumerating is `client.Beta.Organization.Plugins.Versions.List`. Each identifies the plugin by a positional `pluginID` string.

```go
client.Beta.Organization.Plugins.Versions.New(ctx context.Context, pluginID string, params anthropic.BetaOrganizationPluginVersionNewParams) (*anthropic.BetaPluginVersion, error)
client.Beta.Organization.Plugins.Versions.List(ctx context.Context, pluginID string, params anthropic.BetaOrganizationPluginVersionListParams) (*pagination.PageCursor[anthropic.BetaPluginVersion], error)
```